Marisol runs operations for a small architecture firm. She wants to ask Claude what was decided in last month's client calls, but her meeting searches through the Zoom plugin come back with little of use, and her recordings carry hardly any text. She wonders whether something on the Zoom side has to be in place first.

The OAuth setup guide for the Zoom MCP server, part of the partner-built Zoom plugin in Anthropic's knowledge-work-plugins repository, names two such things. The Zoom AI Companion features Smart Recording and Meeting Summary are feature prerequisites for useful semantic meeting search, for meeting assets, and for transcript-rich recording content. These features affect whether recap and transcript content exists for Claude to retrieve. Marisol's next step is to check that both are enabled under the AI Companion account settings in the Zoom web portal.